**Q: Am I right that the Trellis plugin for Claude can give verdict statistics by attorney, and not just overall?**

Yes. The Analytics group of the Trellis plugin, made up of tools whose names begin with `Analytics-`, has two verdict statistics tools. `Analytics-get_verdict_stats` covers verdict statistics overall, and `Analytics-get_verdict_stats_by_attorney` covers them by attorney. The same group includes `Analytics-get_judge_analytics` for judges and `Analytics-get_lawfirm_analytics` for law firms. All four appear in the tool list on the Claude marketplace page for "Trellis - Claude for Trial Court Litigators", whose description names judge and opposing counsel analytics among the uses of the plugin.